**Following a service account's workspace membership over time**

To see when a service account entered a workspace, left it or had its role there changed, query the Claude Compliance API activity feed and match records on `service_account_id` and `workspace_id`. Both fields appear on each of the relevant activities. Joining is logged as `platform_service_account_workspace_member_added`, leaving as `platform_service_account_workspace_member_removed`, and a role change as `platform_service_account_workspace_member_updated`. The `activity_types[]` query parameter narrows the feed to these types, and it cannot be combined with `exclude_activity_types[]`.

```
GET /v1/compliance/activities?activity_types[]=platform_service_account_workspace_member_added&activity_types[]=platform_service_account_workspace_member_removed&activity_types[]=platform_service_account_workspace_member_updated
```